**Correcting a planning assumption: SPIRE is not a prerequisite for federating to the Claude API**

Suppose a project plan lists "deploy SPIRE" as its first milestone, on the theory that Workload Identity Federation (WIF) for the Claude API accepts only SPIFFE identities. WIF is the feature that lets a workload authenticate with a token from its own identity provider. SPIFFE is the CNCF workload identity standard, and SPIRE is its open-source reference implementation. The theory behind that milestone is wrong in two ways.

First, SPIFFE is one identity source among several. WIF also takes identities from Okta and from self-managed Kubernetes clusters. A team that operates its own cluster without SPIRE has nothing issuing JWT-SVIDs, the signed tokens that SPIRE hands to workloads. That team can still reach the Claude API, because the cluster's native projected service account tokens are accepted through WIF. A team that uses Okta federates the identity of an Okta service application instead.

Second, even a team that does want SPIFFE identities is not limited to SPIRE. Anthropic federates with any SPIFFE implementation that emits OIDC-compatible JWT-SVIDs, and several commercial products issue SPIFFE-conformant identities. One condition applies: the implementation has to populate the `iss` and `iat` claims, which Anthropic requires and the JWT-SVID spec leaves optional.

A revised first milestone would record, for each workload, which of these it already has:

- a SPIFFE deployment with a registration entry for the workload;
- a self-managed Kubernetes cluster with no SPIRE, where projected service account tokens are the route;
- an Okta service application.